**`forceLoginOrgUUID` during a migration to Claude Enterprise**

`forceLoginOrgUUID` is an optional Claude Desktop key. Set to the same organization ID as `importThirdPartyHistoryIntoOrgUUID`, it makes the app block Claude accounts that aren't in that organization, which keeps users off another organization or a personal account, where nothing migrates. On Windows, in an elevated PowerShell window:

```powershell
reg add "HKLM\SOFTWARE\Policies\Claude" /v forceLoginOrgUUID /t REG_SZ /d "YOUR-ORGANIZATION-UUID" /f
```

If the cloud provider keys are kept and users click **Sign in with Claude Console**, the key must also include the ID of each Claude Console organization that is allowed.